`max_tokens`, `timeout` and `usage` have different scopes under `betaAutoResumeMiddleware`, the Anthropic TypeScript SDK middleware that resumes a turn that stopped early and returns its output as one response. `max_tokens` and `timeout` apply to each request, not to the turn as a whole. `usage` reports the total for the turn. There is one exception: if more than one model served the turn, `usage` covers only the last model, and `usage.iterations` covers all of them.